**What a full cache hit on a large document looks like**

Picture a 200k-token document already held in the Claude prompt cache and a user who asks a 50-token question about it. The request totals 200,050 input tokens. Of those, 200,000 are retrieved from cache, none are newly written, and 50 appear as `input_tokens`. The 200,000 is reported in `cache_read_input_tokens` and the zero in `cache_creation_input_tokens`. Monitoring that pair in each Claude API response is how a developer tracks the performance of a caching strategy.